A coding auditor at a surgical center compares an operative note with the list Claude returned. The narrative names an unusual single-use device, yet no code for it appears, and he wants to know how that could happen.

One possible cause is a rule in the procedure-coding skill in Anthropic's anthropics/healthcare repository. Claude first abstracts the note, listing each billable service, and then searches for each code with lookup tools such as `search_codes` for HCPCS Level II devices and supplies. The skill's output step covers what happens when that fails: "If a service you abstracted has no matching code in the lookup results and you cannot confidently propose one, omit it rather than guessing."

Both conditions must hold: no match in the lookup results, and no confident proposal. The skill's final output lists only codes, one per line, so the omitted device simply has no line.